Reading a child organization's Plugin installation settings through the Plugins API requires a particular key: one with the `read:org_audit` or `read:compliance_org_data` scope that was created for all linked organizations of a parent. Such a key names the child by UUID or by `org_`-prefixed ID. Other keys are restricted to naming their own organization, and keys that have no organization of their own cannot omit the value. On `GET /v1/organizations/plugins/{plugin_id}/installation_settings`, available to Claude Enterprise organizations only, that value goes in the `organization_id` query parameter.